**Classifying a pasted regulation without pulling feeds**

A user of the regulatory-legal plugin in Anthropic's claude-for-legal repository can have a regulatory development classified simply by pasting its text or a summary, whatever their subscription status. Claude is told to handle what was pasted as one item, log its origin as "manual entry", and move directly to materiality classification in Step 2 without needing to pull any feed. Within the `reg-feed-watcher` skill this route is Tier 3, manual entry.